A Primary Owner at an education technology company opens Claude's settings to link Salesforce and finds two empty credential fields. She has no values to put in them and wonders where they are supposed to come from.

They come from her Salesforce admin. Before the Salesforce MCP connector for the Salesforce in Claude plugin can be configured, that admin follows Salesforce's setup guide to turn on the Salesforce MCP server. The admin then sends her two values belonging to the External Client App: its consumer key and its consumer secret. With those in hand, she returns to Organization settings > Connectors, selects "Salesforce (Beta)," and enters the key as the OAuth client ID and the secret as the OAuth client secret. Salesforce in Claude is in beta on all paid Claude plans for organizations that Salesforce approves.